**How to audit your organization webhook endpoints**

Organization webhooks are a beta feature of the Claude API, and an organization can have up to 32 endpoints, disabled ones included. An audit shows which URLs are registered and whether they are active.

1. **Set the credential.** Put an Admin API key in the `ANTHROPIC_API_KEY` environment variable.

2. **List the endpoints with the Python SDK.**

   ```python
   import anthropic

   client = anthropic.Anthropic()

   endpoints = client.beta.organization.webhooks.list()

   for endpoint in endpoints:
       print(f"{endpoint.id}: {endpoint.url} ({endpoint.state})")
   ```

3. **Handle page sizes.** The underlying request is `GET /v1/organizations/webhooks`, and its default response contains no more than 20 endpoints. An organization near the limit of 32 will not fit on a default page. Either set `limit`, which goes as high as 100, or follow the cursor: while `has_more` is `true`, copy `last_id` from the response into the `after_id` parameter of the next request.

4. **Recognize the empty case.** With nothing registered, the API returns:

   ```json
   {
     "data": [],
     "has_more": false
   }
   ```

5. **Correct subscriptions.** Each endpoint's `enabled_events` field names the event types it receives. To fix a wrong list, send `POST /v1/organizations/webhooks/{webhook_endpoint_id}` with every type the endpoint should have, because the submitted list takes the place of the old one in full. Submitting `[]` is the exception: the endpoint goes on receiving the types it already had.